**Unset `PROJECT_ROOT` and immediate exits**

`PROJECT_ROOT` is the environment variable that `claude_code.py` reads to find its prompts in the long-horizon coding agent demo (anthropics/riv2025-long-horizon-coding-agent-demo, archived). LEARNINGS.md names leaving it unset as the root cause of sessions that completed in about 7 seconds with no code generated. When the target repo had no `prompts/` committed, `SessionManager.get_project_prompts_dir()` raised `FileNotFoundError` and `main()` returned immediately with exit code 0. The outer monitoring loop in `bedrock_entrypoint.py` detected the exited subprocess and called `release_github_issue()`, which applied the `agent-complete` label.